Thinking within a multi-request turn on the Claude API is accounted for according to the request that produced it.

| Thinking from | Counts toward `max_tokens` | Uses the context window | Billed as |
| --- | --- | --- | --- |
| The current request | Yes | Yes | Output |
| Earlier requests of the turn in progress | No | Yes | Input |

A tool loop is a typical case, since a single turn there covers several requests.